Anyone looking for lessons learned from shipping agentic security workflows in production, or for practical patterns for long-running agents that work through complex, multi-step workflows, will find both among the stated topics of one claude.com webinar. That same session explains how Claude is used by Outtake for autonomous investigation and mapping of threat infrastructure at scale. Its title is "Long Running Agents: How Outtake built a cyber investigator on Claude".